The Airwallex Developer Model Context Protocol (MCP) server for Claude tells developers how to begin in one line of its Claude marketplace listing: "Use your sandbox credentials to get started!" The credentials in question are the developer's Airwallex sandbox credentials. The same server brings sandbox testing tools to Claude, alongside Airwallex documentation and API references.